# Worked example: revising an analysis notebook with Claude Code

A developer has a Jupyter notebook with three code cells. The first loads data, the second defines a function called `clean()`, and the third calls `clean()` and prints a table. The request to Claude Code has three parts: put a title at the top, rewrite `clean()`, and add an explanation after it.

Claude does this with the NotebookEdit tool, which changes a notebook one cell at a time and targets each cell by `cell_id`. Three changes mean three calls.

**The title.** Claude uses the `insert` mode with `cell_type` set to `markdown` and passes no `cell_id`. An insert without a target places the new cell at the start of the notebook.

**The function.** Claude targets the second code cell and uses `replace`, the default mode, which overwrites the cell's source.

**The explanation.** Another `insert` names the function's cell as its target, so the new cell lands directly after it. `cell_type` is required here too, and its value is either `code` or `markdown`.

Had the developer also asked to drop a cell, the third mode, `delete`, would remove it.

One job remains afterward. The `replace` cleared the execution count and saved outputs of the `clean()` cell in the file. The developer re-runs that cell and then the table cell, because the table cell uses the function that the replaced cell defines.

This example assumes a UTF-8 file. NotebookEdit refuses to modify some non-UTF-8 files, such as a Windows-1252 notebook.